**I told Claude "Run at most two threads at a time" in my Claude Code project. That's a locked-in limit now, correct?**

It isn't a hard cap. Claude saves preferences like that one to project memory on its own and follows them in later cloud threads, the cloud sessions it starts for your tasks. They are instructions Claude keeps to, not enforced settings.

When you want a preference worded exactly and applied to every thread from the start, add it to the project instructions, the brief that every new thread starts with. For preferences where exact wording matters less, stating them in the conversation is enough. Projects are in public beta on Pro, Max, Ultra, Team, and Enterprise plans.